# Decision Guide: Should This Task Use Orchestrator-Workers?

In the orchestrator-workers pattern, one LLM call (the orchestrator) splits a task into subtasks at runtime, and further calls (the workers) complete them. The Claude Cookbook's Python recipe "Orchestrator workers" (December 19, 2024) gives criteria for choosing it. Work through these questions in order.

**1. Does the task have one clear output?** If it is simple and a single answer will do, stop here. The pattern adds complexity that such a task does not justify.

**2. Is latency critical?** If so, look elsewhere. A run takes N+1 LLM calls: one for the orchestrator and one for each of the N workers. Multiple API calls add overhead, and you pay for it in both time and cost.

**3. Are the subtasks the same every time?** When you could write the list once and reuse it for every input, choose pre-defined parallelization, in which the subtasks are fixed ahead of time instead of being chosen by a model.

**4. Does the best breakdown change with the input?** A yes here, after three noes above, points to orchestrator-workers.

| Situation | Choice |
|---|---|
| Marketing, documentation or creative writing that needs multiple perspectives | Orchestrator-workers |
| Analysis that benefits from different analytical lenses | Orchestrator-workers |
| Problem-solving where the decomposition strategy depends on the problem | Orchestrator-workers |
| Subtasks that never vary | Pre-defined parallelization |
| Simple task with a single, clear output | Not orchestrator-workers |
| Latency-critical application | Not orchestrator-workers |

Before committing, count the calls you expect. An orchestrator that creates five subtasks turns one request into six LLM calls.